Omar's pull request is hectic for an hour after each push and then silent for the rest of the afternoon. Any fixed timer he picks is either too slow during the rush or wasteful during the lull.

He can leave the timing to Claude by omitting the interval from `/loop`, the Claude Code command that repeats a prompt within a session:

```text
/loop check whether CI passed and address any review comments
```

Without an interval there is no fixed cron schedule. After each iteration Claude picks a delay between one minute and one hour based on what it observed. Waits are short while a build is finishing or the pull request is active, and longer when nothing is pending. The chosen delay and the reason for it are printed at the end of each iteration, so Omar can follow the pacing.